`ant apply` is an Anthropic CLI command that syncs file-based definitions for Claude Managed Agents (beta in the Java SDK). Agents and environments are written as files, kept under version control, and then synced with the command. This workflow is the recommended way to define them, ahead of creating them from application code with calls such as `client.beta().agents().create` in the Anthropic Java SDK.